# Shell recipe: a local reading pack for a Claude API agent project

Claude Platform documentation URLs that end in `.md` return Markdown, so `curl` can collect what a team needs for an agent that streams, thinks and calls tools.

```bash
BASE=https://platform.claude.com/docs/en

for p in streaming extended-thinking adaptive-thinking thinking; do
  curl -o "$p.md" "$BASE/build-with-claude/$p.md"
done

for p in overview async-tools make-tool-calls-async async-tool-loop \
  handle-async-tool-output-safely manage-async-tool-calls \
  async-tools-with-other-features async-tool-errors; do
  curl -o "tool-use-$p.md" "$BASE/agents-and-tools/tool-use/$p.md"
done
```

The first loop downloads four pages. The streaming page lists the event types and offers SDK examples and best practices. The remaining three are about thinking, and each answers a different question:

- Extended thinking covers its parameters, what `budget_tokens` requires, and usage examples.
- Adaptive thinking covers setup and effort levels, with examples that use Claude Opus 5.6.
- The general thinking page covers how thinking is configured for each model and how it relates to effort.

The second loop changes folder, because tool use sits under `agents-and-tools/tool-use/` and not under `build-with-claude/`. Its first download, the overview, is the place for the tool definition schema, `tool_choice` options and handling tool results. The other seven downloads document async tools, which have their own pages in that folder.

Whoever writes the stream handler starts with the streaming page, and whoever defines the tools starts with the tool use overview.